The platform team at an aquarium has turned on Microsoft Entra ID authentication for its Foundry resource and asked the exhibit-caption generator, written in Python, to stop using a key. The developer is about to hand-write HTTP calls just to attach a token header.

Anthropic's Python SDK covers this for Claude in Microsoft Foundry. `AnthropicFoundry` takes an `azure_ad_token_provider` argument in place of an API key, and `azure.identity` builds the provider:

```python
from anthropic import AnthropicFoundry
from azure.identity import DefaultAzureCredential, get_bearer_token_provider

client = AnthropicFoundry(
    resource="example-resource",
    azure_ad_token_provider=get_bearer_token_provider(
        DefaultAzureCredential(), "https://ai.azure.com/.default"
    ),
)

message = client.messages.create(
    model="claude-haiku-5-5",
    max_tokens=1024,
    messages=[{"role": "user", "content": "Caption a moon jellyfish tank."}],
)
print(message.content)
```

Requests go through `client.messages.create(...)` exactly as they do with a key. The developer replaces `example-resource` with the aquarium's resource name and, if the deployment has a custom name, uses that name for `model`.